`enabledPlugins` is handled more strictly in two ways as of Claude Code 2.1.349. Interactive sessions stopped loading uninstalled plugins from a project's `enabledPlugins` when the project's `extraKnownMarketplaces` are set up; install the plugins, or run `/reload-plugins`. Startup also stopped downloading a plugin from your own `enabledPlugins` when only the project declares its marketplace, or when the project sets custom environment variables. For that second case, run:

```
claude plugin install
```